**Q: Can spec generation be automated, or does someone prompt Claude every time?**

A: Anthropic's AI-native SDLC playbook advises getting to automation in steps. The prompt in question turns intent.md, the proto-spec of an idea, into spec.md, the requirements and design spec. Run it by hand at first, then codify it as an organization-level slash command. After that, make the acceptance of intent.md the trigger: a non-interactive job fires on the merge, runs the pass with the organization's skills loaded, and commits spec.md as a pull request. From then on, the product owner's first involvement is the review. The CI/CD play in Stage 5: Deploy covers the plumbing.